**Array and object types in a Claude Desktop on 3P profile or registry policy**

Array- and object-typed keys for Claude Desktop on third-party (3P) are written as JSON encoded as a string in a macOS profile or Windows registry policy. The types are:

- `string[]`: `["claude-sonnet-5","claude-opus-5"]`
- `enum[]`, limited to values the key's reference entry lists: `["userPrompts","toolDetails"]`
- object of name to value: `{"X-Org-Id":"team1"}`
- object with the fields its reference entry lists, such as `inferenceIdpOidc`
- `object[]`, an array of objects, such as `managedMcpServers`